**Following several agents in Claude Code for VS Code**

Seeing what each working agent did most recently, with its older steps folded away, became possible on December 1, 2026, through the agent map. The report of an agent that had finished appeared on that agent's card, and rows stated which agent was handling which task. Claude Code 2.1.334 delivered these agent display improvements for the new look in VS Code.